Every new hire at Tomás's property management firm gets a document of instructions to paste into Claude before drafting tenant notices. Half of them forget, and the notices come out in different styles.

Claude Desktop on third-party platforms (3P) lets an administrator prepare projects, with instructions for Claude, and add them to every user's projects. The configuration key is `managedProjects`, and it works in Claude Desktop 20.10192.0 or later.

Order matters. Tomás updates the firm's devices first, because an earlier version doesn't recognize the key. Then he lists the project:

```json
{
  "managedProjects": [
    {
      "id": "tenant-notices",
      "name": "Tenant notices",
      "description": "Draft notices in the firm's format",
      "instructions": "Keep each notice to one page, and put the date first."
    }
  ]
}
```

Each user then finds a copy under **Projects**, and Claude gets the instructions in every task in that project.